The project delete (`DELETE /v1/compliance/apps/projects/{project_id}`) and the file delete (`DELETE /v1/compliance/apps/chats/files/{claude_file_id}`) of the Compliance API can return a 503 that carries no error code. For projects and files in the new projects experience, that response leaves the outcome open: the delete might have run in part or in full. The client retries it as it would after a timeout.